An architecture firm's platform engineer has a release pipeline that packages an in-house drafting add-on for Claude. The pipeline already checks which version is live using a Compliance Access Key, and the engineer wants it to retire old add-ons and adjust how they get installed as well.

These add-ons are plugins, managed in the Admin API's Plugins API for Claude Enterprise. The Compliance Access Key with `read:compliance_org_data` covers that API's read endpoints while the Compliance API is on. Writes take a different credential: an Enterprise Admin API key with the `write:plugins` scope. That key is the one to use for creating, changing or deleting a plugin, for changing a plugin's installation settings, and for changing a plugin marketplace's settings.

The pipeline can keep the compliance key for its version checks and send each modifying step with the Enterprise Admin API key.